`eval_queries.json` is an example name for a JSON file that holds trigger eval queries for an Agent Skill, which are realistic user prompts labeled with whether the skill should activate. The file contains an array of objects. Each object has a `query` string with the prompt and a `should_trigger` boolean with the expected outcome.

```json
[
  { "query": "whats the quickest way to convert this json file to yaml", "should_trigger": false }
]
```